Four pieces of information describe when a Claude Managed Agents deployment runs on a timer: the cron expression, its timezone, the start time of the latest scheduled run, and the times of upcoming occurrences. Terraform users get them as `expression`, `timezone`, `last_run_at` and `upcoming_runs_at`, all read-only. They are grouped in the `cron` object nested under `schedule` in the Anthropic Terraform provider's `anthropic_beta_deployment` data source.